**Q: I hand off a lot of work and lose track of who owes me what. My understanding is that the productivity plugin can tell me how long things have been pending, as well as listing them. True?**

True. The `TASKS.md` file used by Anthropic's productivity plugin has a section called Waiting On. When you ask "what am I waiting on", the plugin's task-management skill instructs Claude to read that section and note how long each item has been waiting. A related convention in the same skill is to include "since [date]" on waiting items, which records in the file when the wait began.